**Q: Go developer here. Python examples pass `tools=` to the Managed Agents worker. What's the Go equivalent, and do I keep the built-in tools in there?**

In Go the factory is called `ToolsFunc`. It plays the same role as `tools` on `EnvironmentWorker`, the SDK worker for Claude Managed Agents (beta) self-hosted sandboxes. You pass your custom tool through that factory alongside the built-in toolset, so yes, both go in. For comparison, the Python argument looks like this, where `get_order_status` is the custom tool:

```python
tools=lambda env: [*beta_agent_toolset_20260401(env), get_order_status]
```

Go is one of only three SDKs that have `EnvironmentWorker`; the others are Python and TypeScript. Remember also to declare the tool on the agent as a `custom` entry with a matching `name`.